**Confirming that an old credential was retired**

Hannah leads a key rotation for her team's backend services. An engineer says the old key for one service has been shut off, and she wants to verify it before ticking the task off.

Anthropic's Compliance API logs `service_key_revoked` when an org service key is revoked. Hannah queries the activity feed for it:

```
GET /v1/compliance/activities?activity_types[]=service_key_revoked
```

Two fields identify what was revoked. `service_key_id` is the tagged ID of the revoked service key, and `service_name` names the org service. Both are required strings on this activity type, which has no field for the key's human-readable name, so she matches on the ID from her rotation list. She pages through results until `has_more` is `false`, since a short page doesn't mean the list has ended.